# How to keep a seat tier away from some organizations in Claude for government

In Claude for government, a seat entitles one person to use Claude and always belongs to a seat tier. A billing account's pool of seats is divided among the organizations that the account funds. An organization can put people on a pooled tier only while it holds seats on that tier, so an allocation of 0 is the way to reserve a tier for other organizations.

You need to be able to change the billing account's seat allocations. Repeat these steps for each organization that shouldn't use the tier.

1. **Check whether the organization uses the tier.** If it doesn't, go to step 4.
2. **Give it somewhere to go.** Allocate enough seats to the organization on a different tier.
3. **Ask the organization's owners to move three things to the other tier:** their group mappings, the **New members start here** mark, and anyone who is still on the old tier.
4. **Set the allocation to 0.** Open the **Seats** page in the tenant admin portal, find the organization's name, and enter 0 in the number field for the tier.
5. **Click that organization's Save button.** Each organization has its own **Save**, and a saved change takes effect immediately.

After the save, the organization can no longer place people on the tier, but the tier is not hidden from it. Its owners continue to see the tier, listed among the tiers that the organization has no seats on.